Priyanka, a data analyst who recently started using Claude Code, wants to hook it up to a few cloud services her team uses. Web searches turn up scattered repositories of unknown quality, and she would prefer to start from a list that someone has reviewed.

The Anthropic Directory at claude.ai/directory lists reviewed connectors. These connectors use the same Model Context Protocol (MCP) infrastructure as Claude Code, where an MCP server is what gives Claude Code access to a tool, database or API. Because the infrastructure is shared, any remote server listed in the Directory can be added to Claude Code with `claude mcp add`. For a remote HTTP server, the command takes a name and the server's URL:

```bash
claude mcp add --transport http <name> <url>
```

Priyanka should still verify that she trusts each server before connecting it, as servers that fetch external content can expose her to prompt injection risk.